**Site approvals in Claude in Chrome**

Claude in Chrome, Anthropic's browser extension, follows the permission mode when used from Claude Desktop on third-party (3P). Outside **Auto mode** and bypass permissions mode, Claude asks the user to approve each site. In Claude Desktop 19.28495.1 or later, a task in **Auto mode** uses most sites without that question, as a Code session does. Two rules hold in every mode: Claude asks before each action on a site that Anthropic rates as high-risk, and it can't use a site that the admin blocks.